`Params` classes in the Anthropic Java SDK describe requests to the Claude API. A developer builds an instance of one and hands it to the matching client method, and the SDK deserializes the response into an instance of a Java class. For Messages, the pairing is `MessageCreateParams` going in and `Message` coming back. With `client` as an `AnthropicClient` and `params` as a built `MessageCreateParams`:

```java
Message message = client.messages().create(params);
```